# Code review: a Python backup helper for Claude Desktop on third-party (3P)

In Claude Desktop on third-party (3P), every task or Chat conversation that runs on the device has a `local_<uuid>.json` file and a working directory beside it, under `local-agent-mode-sessions/` in the app's application-data directory. The submitted helper tries to find those working directories:

```python
def working_dirs(app_data):
    root = app_data / "local-agent-mode-sessions"
    return [p for p in root.rglob("*") if p.is_dir() and len(p.name) == 8]
```

**Finding 1: one naming form is missed.** A new session normally gets the first eight characters of its UUID as the directory name. When that name is taken, the session gets `local_<uuid>/`, and directories made by earlier app versions keep that longer name too.

**Finding 2: false matches.** Parent directories can have eight-character names as well. The search should cover only the directory that holds the `local_<uuid>.json` files.

Suggested revision:

```python
def working_dirs(app_data):
    root = app_data / "local-agent-mode-sessions"
    found = set()
    for record in root.rglob("local_*.json"):
        uuid = record.stem[len("local_"):]
        for name in (uuid[:8], record.stem):
            candidate = record.parent / name
            if candidate.is_dir():
                found.add(candidate)
    return found
```

**Finding 3: exclusions for the wider backup job.** Any job that copies the whole application-data directory should skip `Crashpad/`, `Crashpad-local/`, and `Crashpad-log/`. The crash dumps there are unencrypted and can include conversation text or a credential. It should also skip `sentry/queue/`, which stores crash reports that have not been sent.

To clear these files from a device, quit Claude Desktop first, then remove `sentry/queue/` and the `.dmp` files under the three Crashpad folders.